**How `alias_httpx()` is used in an application**

`alias_httpx()`, a function in the `httpx2` package, gives an application upgrading to the `anthropic` Python SDK 1.x a second route through the HTTP migration: existing `httpx` imports stay as written, and one call goes at the top of the application's entry point. The alias also covers libraries that work by patching `httpx`, namely mocking tools like `respx`, `pytest-httpx` and `vcrpy`, and instrumentation like OpenTelemetry and Sentry. Choosing between the alias and import edits is the project owner's decision.

```python
import httpx2

httpx2.alias_httpx()
```